# Code review: one branch for every local session 503

A pull request adds error handling to a Python exporter that reads Compliance API transcripts of local sessions (sessions run on users' machines) from `GET /v1/compliance/apps/sessions/local/{session_id}/messages`. Here `error` is the parsed `error` object of a 503 body:

```python
def handle_503(error):
    if error["type"] == "overloaded_error":
        return "retry"
```

**The type does not discriminate.** All four local session 503 bodies (index, captured content, retention overrides, tags) carry `overloaded_error`. This is among the few Compliance API errors where the handler has to inspect `message`.

**Retention errors should not loop.** When the retrieve or messages endpoint reports that it cannot evaluate retention overrides, skip the session ID, finish the other sessions, and revisit it on a later run with a fresh messages walk that omits `page`.

**Tags need a minimum wait.** If the API cannot read a session's tags, exponential backoff applies, with a floor of the seconds in `retry-after` and an unchanged cursor.

```python
def handle_503(error):
    message = error["message"]
    if "retention overrides" in message:
        return "skip session until a later run"
    if "tags of one or more sessions" in message:
        return "back off at least retry-after, same page"
    if "Captured content" in message:
        return "back off, same page, count recurrence per organization"
    return "back off, same page"
```

**The cursor stays put.** "The local-sessions index is temporarily unavailable" is a transient listing failure from load or a backend condition. "Captured content is temporarily unavailable" means transcript content cannot be returned now and is usually transient. Neither response holds data, so retry with backoff on the same `page`.

**The counter matters.** An unusable customer-managed encryption key yields the same `Captured content` text and never shows up as `not_captured`. Repeated failures within one organization are the sole clue.